Picture an agent that reviews hundreds of documents by writing a dynamic workflow script (beta) with one agent per document. On a self-hosted Claude Managed Agents server, the agents from such runs leave the server's allowance for other turns untouched. Each server runs as many as 128 workflow agents simultaneously, and its 128 other turns remain available alongside them. Both numbers are per server, and they describe a server where `scheduler.max_concurrent_turns` has been left at its default.